Facing a budget review, the developer of a customer-support bot on the Claude API plans to drop to a cheaper model on day one and tidy up the requests later. It looks like the quickest route to a smaller number.

The order should be reversed. Cost work on the Claude API starts with free wins: prompt caching, input-token hygiene, loop hygiene, output-token hygiene and batch processing. These lower the bill without lowering output quality. Tradeoffs come last: budgets, effort, model choice and multi-model architectures. Each tradeoff changes what the model can do, and overshooting on one costs quality that the free wins never touch.

For the support bot, that means caching and cleaning up requests first, then looking again at cost per resolved ticket. A model switch is considered after that, with cost and quality read together.